**Single schema on Bedrock, bursty traffic, compile errors**

*Our Bedrock job fires requests in big bursts, all sharing one JSON output schema for Claude structured outputs. I believed one schema made us immune to compilation errors.*

One schema doesn't give immunity. Certain requests are more likely to get the schema compilation errors (429 `schema_compilation_rate_limit_exceeded` or 529 `overloaded_error`) even when only one schema is in use:

- Requests on Amazon Bedrock or Claude Models on Google Cloud (Google managed)
- Requests from an organization with HIPAA readiness enabled
- Requests in a workspace with a customer-managed encryption key

Your job falls in the first group, so send the requests more slowly and retry failures later. On those two platforms, using up the organization's compile-time share returns a 529 where other platforms return a 429.